**New admin here. Our Claude usage history predates the session-counting update. Will the analytics API redo those old numbers, and can I see which counting method applied to a particular chat?**

The answer to both is no. With the session-counting change Anthropic announced on Nov 20, 2026, the Claude Enterprise Analytics API doesn't recount earlier activity. The API also doesn't say which rule, old or new, counted a given chat. The old rule counted a chat as a session after it moved into a Cowork cloud sandbox where Claude runs code, including on later days. The new rule counts a chat in Chat and Cowork unified on each UTC day that Claude successfully runs a Bash command or creates or edits a file in it, and it reaches chats gradually.